Someone searching the `anthropics/claude-cookbooks` GitHub repository for multi-agent examples will find two notebook titles on that topic in `patterns/agents`. Multi-Agent Teams Under Latency Pressure and Budgets is the file `latency_multi_agent.ipynb`, while Async Multi-Agent Orchestration is the file `async_multi_agent_orchestration.ipynb`. The two are among the detailed examples of the Building Effective Agents Cookbook.